**Does a session with workflows need extra cleanup code?**

No extra archiving logic is called for. A team that already archives completed subagent threads in Claude Managed Agents (beta) might expect to extend that routine once the primary agent writes workflows, the programs that the server runs. An archive attempt on those threads cannot be made during an open run, and the server takes care of archiving them anyway. This exception covers the session threads created by a workflow run.